**Typing the preview store in Python**

*I want type hints on my live-preview code for Claude Managed Agents. Is the accumulated preview a plain string, so `dict[str, str]`?*

Not if you use the Python SDK's helper, `accumulate_managed_agents_event`. It folds `event_start` and `event_delta` events, the Managed Agents beta's preview events, into an `agent.message` snapshot that has content blocks. Store those snapshots by event ID:

```python
previews: dict[str, BetaManagedAgentsAgentMessageEvent] = {}

# For an event_delta: prior snapshot first, stream event second
preview = accumulate_managed_agents_event(previews.get(event.event_id), event)
```

The helper takes care of the content-block `index`, but the dictionary is your responsibility in Python. When you need a string for display, join `block.text` across `preview.content`. A snapshot is a best-effort preview, and the buffered `agent.message` replaces it once that event arrives.